Which Claude models can skip up-front reasoning on Microsoft Foundry depends on how Foundry is hosted. One variant lists ten models, while the other lists only Claude Haiku 4.5, Haiku 5.5, Sonnet 5, Sonnet 5.5, Opus 4.8 and Opus 5 for turning off thinking with `thinking.type` on the Messages API. Of these, Haiku 5.5, Sonnet 5.5 and Opus 5 need effort no higher than `high`. The six-model list belongs to Microsoft Foundry (hosted on Azure), and the longer one to Microsoft Foundry (hosted on Anthropic).